**Should you strip reasoning before falling back to an older model?**

Removing `thinking` blocks by hand is unnecessary to avoid an error or a charge when a Claude Fable 5.1 conversation falls back to Claude Opus 5 or Claude Fable 5. Tokens the older model cannot read are omitted from that call only and are not billed, your `messages` array keeps every block, and as of 2026-09-03 neither `prefix_mismatch_behavior` mode (`"error"`, `"drop_block"`) returned a 400. This Claude API behavior is the downgrade case: the reasoning is lost for one request, while the request itself completes.